**Can Claude talk to our internal billing service from Slack without someone pasting a key into the chat?**

Yes, if your organization is on Claude Enterprise. A Claude Tag Bundle can hold credentials for outside services, and a billing API is a typical case. Once the credential is stored in the Bundle and the Bundle is attached to the channel or workspace, Claude can work with that service from Slack.

You also don't need a person to maintain those credentials by hand. The Claude Tag API, which is in beta and limited to Claude Enterprise organizations, lets your own systems add credentials to a Bundle and rotate their secrets later.